**Backslashes in Bash commands on Windows**

Bash commands in Claude Code on Windows began treating backslashes the way Git Bash does in version 2.1.340 (December 8, 2026). Skills and instructions should be checked for commands with two backslashes in a row. Version 2.1.341 (December 9, 2026) followed up by refusing most commands whose backslashes a `PreToolUse` hook doubled. Such a hook should be removed: it isn't needed since 2.1.340, and it can make `rm` delete the wrong files.